**Whether a good-faith report is welcome**

A computer science student named Tobiah likes to examine public code for weaknesses. He has been looking at teaching tools that help write lesson plans and math checks, and he wonders how the company behind them regards outsiders who look for flaws.

Anthropic answers this in SECURITY.md, the security policy of anthropics/k12-teacher-skills, the GitHub repository that it maintains for the agent skills included with Claude for Teachers. The policy states: "The security of our systems and user data is Anthropic's top priority." It also says that Anthropic appreciates "the work of security researchers acting in good faith in identifying and reporting potential vulnerabilities."

Tobiah notes the condition in that wording: the appreciation is for researchers acting in good faith. If he validates a vulnerability, the same policy asks him to report it through Anthropic's submission form on HackerOne, where its security program is managed.